Priya is writing the service that receives event notifications from the Claude API. Her first draft parses everything into one struct designed around sessions, and she wants to know how many other shapes it must accept.

The Claude API's beta webhooks describe event data with `BetaWebhookEventData`. It is a union, meaning a value is one of several object types, and it has 51 members. Three of them are `BetaWebhookSessionCreatedEventData`, `BetaWebhookSessionPendingEventData` and `BetaWebhookSessionRunningEventData`, and 48 more follow.

A single session-shaped struct does not fit, because beta webhook event data differs from type to type. Data with `type: "vault.created"` carries `vault_id` and `workspace_id`, while data with `type: "external_key.failed"` carries `external_key_id` and no `workspace_id`. Priya should model the data as a 51-way union and give each member that she handles its own fields.